**Legacy Cowork administration on Team and Enterprise plans**

The legacy Cowork admin settings let owners of a Claude Team or Enterprise organization decide three things: who can use Cowork, where its tasks run, and which actions need approval. They apply only while members still see **Chat** and **Cowork** as separate options. An organization that has **Chat and Cowork unified** turned on follows a different setup, the one for the unified Claude experience, which has one support article for Team organizations and another for Enterprise organizations.